Summer break is coming, and the team behind a school homework helper wants to switch its tutor off until classes resume. One engineer suggests shelving the tutor now and restoring it in September.

The tutor is a Managed Agents agent on Claude Platform, and the shelving call he has in mind is `POST /v1/agents/{id}/archive`. That call does not work as a pause. Archiving is permanent and leaves the agent read-only. Sessions (stateful interactions with the agent) that already exist continue to run, but no new session can reference the agent, and there is no unarchive call to use in September. Agents have no `delete`, so archived is the terminal state of their lifecycle.

For a seasonal break, the team should leave the agent unarchived and have the app stop creating sessions. A production agent should never be archived as routine cleanup.